**Detecting pipeline failures and finding root causes with an agent**

Analyzing CI/CD pipelines and detecting their failures in real time is one job that an agent built on the Claude Agent SDK can take on. Responding to incidents with automated root cause analysis is another, and automating production workflows so that monitoring leads to actionable insights is a third. Anthropic's claude-cookbooks repository covers these three in the notebook `02_The_observability_agent.ipynb`, the recipe titled "The Observability Agent".